**How to Turn a Long Recording into Social Clips with Descript and Claude**

The Descript plugin for Claude can take a long recording, such as a webinar or an interview, and cut it into short clips for TikTok, Instagram, or YouTube.

1. **Supply the recording.** Start from a file, a link, or your Descript drive.

2. **Describe the clips.** The plugin finds the strongest moments in a long recording and cuts vertical clips with captions and speaker cropping. Descript's marketplace listing suggests this wording: "Find the three best moments in this interview and make vertical clips with captions."

3. **Polish the picture.** You can ask for titles, animated text, lower thirds (text placed in the lower part of the frame), and b-roll (supplementary footage). The background can be blurred or replaced. Eye contact can be fixed so that the speaker looks directly into the camera.

4. **Handle other languages.** Captions can be added to any video, and subtitles can be translated into more than 60 languages. One suggested prompt combines translation with export to SRT, a subtitle file format: "Add Spanish subtitles and export the SRT file."

5. **Ask for a promo if you want a single short piece.** The listing's example for this case is "Make a 30-second promo from my footage, with music and b-roll."

At each step you describe the outcome you want in ordinary language, as the sample prompts do.